**Q: For schema retrieval in text-to-SQL with Claude, I assumed you embed one chunk per table. Is that what the Cookbook does?**

No, it indexes per column. The Claude Cookbook's Text to SQL guide (Python, September 23, 2024) prepares a SQLite schema for Retrieval Augmented Generation (RAG) by making one item for every column. Each item has a `text` string to embed and a `metadata` dictionary that searches return:

```python
schema_data = [
    {
        "text": f"Table: {table[0]}, Column: {col[1]}, Type: {col[2]}",
        "metadata": {"table": table[0], "column": col[1], "type": col[2]},
    }
    for table in cursor.fetchall()
    for col in cursor.execute(f"PRAGMA table_info({table[0]})").fetchall()
]
vectordb.load_data(schema_data)
```

Here `cursor` has just queried SQLite for its table names, and `vectordb` is an instance of the guide's own `VectorDB` class. Its `load_data` method embeds the texts with the VoyageAI `voyage-2` model and saves them.